**Chat controls on Claude Team and Enterprise plans**

Chat controls are the permissions for creating and modifying chats, using projects, and using the new version of projects, which is in beta. On Claude Team and Enterprise plans, all four built-in roles have them: User, Admin, Owner and Primary Owner. The new version of projects carries one condition, which is that it must be turned on before these roles can use it.